**Q: What quality-control cutoffs does the Bio-Research plugin's scvi-tools skill use for dropping cells and genes?**

The basic filtering step in the data preparation reference of Anthropic's scvi-tools skill applies four thresholds. Cells need at least 200 genes (`min_genes=200`) and at most 5,000 (`max_genes=5000`). Their mitochondrial percentage, stored in `pct_counts_mt`, must be below 20. Genes are kept when they appear in at least 3 cells (`min_cells=3`).

```python
sc.pp.filter_cells(adata, min_genes=200)
sc.pp.filter_cells(adata, max_genes=5000)

adata = adata[adata.obs['pct_counts_mt'] < 20].copy()

sc.pp.filter_genes(adata, min_cells=3)
```

Here `sc` is scanpy. If `pct_counts_mt` is not already present, flag the mitochondrial genes in `adata.var['mt']` and run `sc.pp.calculate_qc_metrics(adata, qc_vars=['mt'], inplace=True)` before the third filter.